After her colleagues restructured an old inventory module, a quality assurance engineer at a grocery distributor found she had almost nothing to confirm it still worked. The original authors wrote few checks, and she does not know which areas are unprotected.

Anthropic's code modernization page covers this under "Automated testing and validation." It says Claude Code can do three things. It can create unit tests, which check small pieces of code individually, for refactored code, meaning code that has been restructured. It can identify missing test coverage, pointing to the parts no test exercises. And it can help write regression tests, which check that behavior that worked before a change still works afterward. Applied to the inventory module, these capabilities would let the engineer locate the gaps, add unit tests for the restructured parts, and build regression tests with Claude Code's help.